**Q: Any attendee with my Zoom app open can launch the immersive layout, can't they?**

No. In the Zoom Apps SDK Layers API, only a meeting host can set the rendering context to immersive, the view behind Team and Presentation modes that is started with `zoomSdk.runRenderingContext()` and `view: 'immersive'`. Only one immersive context can exist at a time, so a second attempt to start one fails with an error. To transition the other participants, the host must use `sendAppInvitationToAllParticipants`, which is also one of the capabilities a Layers app declares in `zoomSdk.config()`. The Layers API reference in the partner-built Zoom plugin for Claude lists all three points among its constraints.